An undocumented endpoint can still be reached from the Anthropic Python SDK, even though the library's types target the documented Claude API. Client options such as retries keep applying to the call. The way in is a method named after the HTTP verb, such as `client.post` or `client.get`. Below, a client with `max_retries=5` posts to the placeholder path `/foo`.

```python
import httpx2
from anthropic import Anthropic

client = Anthropic(max_retries=5)

response = client.post("/foo", cast_to=httpx2.Response, body={"my_param": True})
print(response.json())
```